A channel sales rep researches a reseller that her team has never tracked. It looks promising, and she wants it among her company's accounts without typing the details in herself.

The account-research skill of the Common Room plugin, in Anthropic's knowledge-work-plugins repository, has Claude raise this when a researched company isn't in Common Room. It asks:

```
Want me to save [Company] to Common Room?
```

Only if the user agrees does Claude create the organization, using commonroom_create_object. What it passes depends on the earlier lookup. If Prospector, which holds companies outside the workspace, found the company, Claude passes `prospectorCompanyId`. If Prospector didn't find it, Claude passes the domain instead. Should the rep say no, the reseller isn't created.